# Comparison: the two `/healthz` bodies in a Claude Code self-hosted environment

A Claude Code self-hosted environment (public beta, Team and Enterprise plans) has a runner that executes cloud sessions and an optional orchestrator that starts runners as sessions queue. Each serves `/healthz` on its health port, and their bodies differ.

| Process | Body fields |
| :- | :- |
| Runner | `status`, `runner_id` (form `ccrunner_...`), `active_sessions`, `connected`, `last_error`, `last_poll_at`, `last_poll_age_ms` |
| Orchestrator | includes `connected`, `last_error`, `queue_counts` |

The name `last_error` turns up in three places, so check which one you are reading.

On the runner, `last_error` explains why the last poll failed. It requires Claude Code v2.1.347 or later, as does the runner's `connected`. The text can reveal host names and can repeat what a proxy or the server said, and anyone who can reach the health port is able to read it.

At the top level of the orchestrator's body, `last_error` is the reason given when `connected` is `false`, meaning the most recent poll didn't succeed.

The third occurrence sits inside the orchestrator's `scm_connector` object, next to `connected`, `last_connected_at`, `reconnects`, and `requests_forwarded`. That object and the field `scm_connector_connected` describe the SCM connector, a connection designed to let hosted flows reach a GitHub Enterprise Server host inside your network. Both are `null` when `--scm-connector-host` isn't set. Because the SCM connector isn't available, its flags should be left unset, and `null` is the value to expect.